Reviewing a colleague's Python change at a wedding venue booking service, a developer spots that it sends only the ID of the new seating-chart helper. The events team still depends on the helper that Claude already has in Slack.

The change targets a Claude Tag Bundle, which gives Claude tools in Slack and loads plugins into its sessions. An update replaces the Bundle's whole plugin list, so sending the new ID alone would remove `plugin_01Hq3vX8kZcN2mB7pR4tY9wL`. Both IDs belong in the request:

```python
client = anthropic.Anthropic()

result = client.beta.organization.claude_tag.bundles.plugins.update(
    "capp_011CZkZjLP1cWxj5EtMmdgbq",
    plugin_ids=["plugin_01Hq3vX8kZcN2mB7pR4tY9wL", "plugin_01Mr2wP7sU3aJ8vX5cY6nS9t"],
)
```

The existing IDs should come from a fresh read of the Bundle, and the key needs `write:claude_tag`. This is the Claude Tag API, a beta for Claude Enterprise organizations only.